A quality manager suspects that some records are wrong in themselves: a stoppage that finished before it began, a defect report pointing at the wrong job. She wants them found without anyone quietly tidying them.

In the Claude for Manufacturing plugin, the data-consolidate skill runs integrity checks on every row, in code. They cover:

- the sign of a quantity, since NetSuite writes sales order and fulfilment lines as negative and Infor M3 writes them positive;
- a downtime event that ends before it starts, or whose duration disagrees with its own start and end;
- an NCR (nonconformance report) whose part or date disagrees with the production work order it cites.

Every failure becomes a named value in the row's `integrity_flags`, is counted in the figures block and is reported. None is fixed silently. The checks are detailed in `reference/join-keys.md` under *Integrity checks*.